**Who received Claude's expanded voice features, and where**

All Claude chat users were included, on three platforms: web, desktop and mobile. Anthropic labeled the release a beta. What reached them was a choice of models for spoken conversations, the use of connected tools by voice, and many additional languages, with some of the models and tools reserved for paid plans. The release in question is the update to Claude's voice mode dated July 23, 2026.